For his coffee subscription, a small roaster asks Claude for an 8-second clip of a creator holding the bag and saying one line. The clip is short, so a simpler video model might look sufficient.

The `quickdesign` skill, which teaches Claude to use the `quickdesign` media CLI, says not to downgrade to `seedance-2.0-i2v` because a script is "short enough". Its default is `seedance-2.0-r2v` (reference-to-video) for any UGC, talking-avatar, promo, explainer or multi-scene work, regardless of duration or segment count. According to the skill, R2V handles 4-15s single shots just as well as multi-segment work, and it preserves `@Image1` references, multiple `--reference-image` flags and `--reference-audio` voice continuity.

Two conditions allow a switch: the roaster explicitly opts in to another model, for instance by saying "use Sora 2", or R2V is unavailable in the registry.